The quarter has just closed, and a fund controller has valuation packages from the general partner (GP) waiting for review. Down the hall, a colleague pricing a new acquisition asks whether the controller's tool would also help underwrite that deal.

The controller's job fits the `valuation-reviewer` component of the Valuation Reviewer plugin in the Claude marketplace. It ingests GP valuation packages for a fund, runs them through the valuation template, and stages reporting for limited partners (LPs), the fund's investors. The plugin's listing sets a clear boundary on it: "Use for quarter-end portfolio valuation review — not for deal-time underwriting." The controller therefore uses `valuation-reviewer` for the quarter-end review and tells the colleague that underwriting a live deal falls outside what this component is meant for.